**Enterprise Owners and the Claude Tag connector prompt**

An Owner of a Claude organization on the Enterprise plan can remove one of the two Allow choices from the prompt that Claude Tag shows before it uses a person's personal connectors in a channel. The two choices are Allow, where Claude posts directly after a sensitivity check that can miss things, and Allow with review, where the person approves every response before it posts.